**The one practice to adopt first with Claude Code**

A test suite, a simulator, a browser or a set of bash commands can each let Claude see whether its output is correct. With that feedback available, Claude Code keeps iterating on its own until the result is right, and final quality goes up markedly. Which tool fits varies by domain, though the principle stays the same. The Claude Code team ranks this practice above all its other tips and calls it verification.